Kwabena teaches programming and customizes Claude Code for his workshops. He has written an output style, and he is looking for an option about keeping the coding instructions when that style is in use. He also has a hook for notifications and wants values to match those events against.

Both arrived in Claude Code 2.0.37. For output styles, the release added the `keep-coding-instructions` option to frontmatter, the block of metadata at the top of the style's file, so that is where Kwabena sets it. For hooks, 2.0.37 added matcher values for Notification hook events. These two items are what the changelog lists for that version, one under Hooks and one under Output Styles.